An engineering manager is asked how long it will take before her team's agent pipeline can run without someone clicking approve, and she has no reference point. One account comes from Michael Carpenter of Twilio, who built the Feature Factory with Claude Code. The system passes an idea through architect, spec, test generation, development, review and documentation subagents. Carpenter said the move from supervised to autonomous operation took 23 design decisions and 40 days. On day one he had human approval gates after every pipeline phase, which meant six interruptions per feature. By day 45 the system ran headless, with no human in the loop, making real phone calls with real validation. He said each step was earned. These figures describe one person's solo project, so the manager can cite them as Carpenter's experience with a staged path.